**Status came back empty for one customer. Which workspace do they belong in?**

*Q:* Anthropic told us our end customers apply to it directly for zero data retention (ZDR) on Covered Models. One user profile on the Claude API has no exemption status at all. Is that "not decided" or "fine"?

*A:* Treat it as not approved. Routing depends on a single field of the user profile, `programs.efs.features.data_retention_exemption.status`. When it reads `active`, send that end customer's requests through your workspace with ZDR. Any other value, or no value, keeps them in your workspace with 30-day retention. One limit applies even to `active`: if the end customer also serves Claude to its own customers, only its internal use goes through the ZDR workspace.